**There are so many artifact sharing flags in the effective settings response. Which ones cover org-wide sharing, seeing viewers, and email invites?**

Three separate Boolean settings from the Anthropic Compliance API endpoint `GET /v1/compliance/organizations/{organization_id}/settings` handle those:

- `artifact_organization_wide_sharing_enabled` tells whether members can share artifacts with the whole organization (admin setting "Organization-wide sharing").
- `artifact_presence_enabled` tells whether people can see who is viewing an artifact (admin setting "Viewer activity").
- `artifact_outside_organization_invites_enabled` tells whether members can invite people outside the organization to an artifact by email (admin setting "Email invitations outside your organization").

Be careful with the last one if you have a parent organization: a separate setting controls invitations within the parent organization. The quoted labels can change and can differ between organizations.